**Does connector data come out of the Compliance API, and can every Claude customer get it?**

No on both counts. An organization's connectors, and its members' requests for them, belong to the Connectors API, which is part of the Admin API. You can still use a Compliance Access Key there: with `read:compliance_org_data`, and while the Compliance API is on, it calls the read endpoints directly. As for availability, the Connectors API is in beta for Claude Enterprise organizations, and organizations with HIPAA readiness enabled can't use it. The paths begin with `/v1/organizations`, and each request must carry the header `anthropic-beta: ce-connectors-2026-09-16`.